**How Enforce verdicts and Mode combine in Inference hooks**

**Enforce verdicts** and **Mode** are the two settings that determine the enforcement state of Claude Enterprise Inference hooks, which ask an AI security server for allow or deny verdicts.

| State | Enforce verdicts | Mode | Effect |
| --- | --- | --- | --- |
| Off | Off | Any | The server is never contacted and nothing is inspected. |
| Shadow | On | **Shadow mode** | The server receives what you chose to check and returns verdicts, but a deny blocks nothing. |
| Enforcing | On | **Allow the request** or **Block the request** | A deny blocks the request. |